Sales reps at Nadia's company ask Claude to draft follow-up tasks, then retype each one into the customer database by hand. Nadia, the developer who owns that database, wants Claude to find an account, add the task, and update a due date itself.

Those are jobs for MCP tools. The Model Context Protocol (MCP) is Anthropic's open standard for connecting AI applications with tools and data sources. An MCP server exposes capabilities to Claude as tools, resources, and prompts, and tools are the actions Claude can perform, such as search, create, and modify. Nadia's three needs map directly onto those examples: finding an account is a search, adding a task is a create, and changing a date is a modify. Each tool she defines must declare both the `readOnlyHint` and `destructiveHint` annotations, which indicate whether it only reads data or can modify or delete it.